**Question:** Console navigation help, please. Where are my OAuth app's linked customers, and what numbers do I get?

**Answer:** Two Claude Console screens list them for Claude Platform OAuth linked billing (beta). One is your app's **Overview** tab. The other is the User profiles page at https://platform.claude.com/customers/user-profiles, where each user profile in your organization represents a customer.

For usage, go to User profiles. It shows **Requests**, **Tokens** and **Your spend** per profile over the last 28 days. Clicking a profile lets you view its usage over the last 7, 28 or 90 days. The figures refresh about once an hour, so they aren't live.